Small-business owners describe a landing page, and a website builder has Claude pass the markup to a custom `render_page` tool. The developer wants finer-grained streaming of that tool's input to feed a live preview, while the short `set_theme` tool should keep behaving as it does.

The Claude API makes this a per-tool choice through `eager_input_streaming`. On the `render_page` definition, enable fine-grained input streaming:

```json
"eager_input_streaming": true
```

On `set_theme`, `false` keeps standard buffered streaming:

```json
"eager_input_streaming": false
```

Only user-defined tools accept the property. It isn't available on Anthropic-provided tools, whether they are server tools such as web fetch or client tools such as the text editor (`text_editor_20250728`). If the builder later hands its file edits to that text editor tool, the setting can't move with them.